Three questions can rule out adding tools to a Claude API feature. Can training alone supply the answer, as it does for a summary, a translation or a general-knowledge reply? Is the exchange a single question and answer that has no side effects? Would the delay of calling a tool dominate a trivial response? A yes marks one of the cases where tool use, Claude's mechanism for requesting that an operation be run, doesn't fit.